**Pre-migration checklist: Claude Opus 4.8 to Claude Opus 5.6**

Anthropic lists Claude Opus 4.8 as a legacy model and suggests moving to Claude Opus 5.6, the current model in the Opus line. Claude Opus 4.8 remains available, which leaves time to work through these checks.

1. **Find requests that leave effort unset.** The effort parameter steers how much the model thinks. Its Claude API default is `high` on Claude Opus 4.8 and `medium` on Claude Opus 5.6, so such a request changes effort level when only the model changes. If you are weighing other targets, Claude Sonnet 5.6 and Claude Haiku 5.5 also default to `medium`, and Claude Fable 5.2 defaults to `high`. A model listed without a default does not support effort at all.

2. **Note the thinking label.** Both Opus models use adaptive thinking, where the model chooses how much to think. Claude Opus 4.8 is listed as "Adaptive" and Claude Opus 5.6 as "Adaptive (always on)". The manual `budget_tokens` mode, called extended thinking, belongs to earlier models.

3. **Inventory batch jobs that write more than 128K tokens.** These depend on the `output-300k-2026-03-24` beta header, which allows up to 300k output tokens on the Message Batches API. The supported models are Claude Opus 5.5, 5, 4.8, 4.7 and 4.6, Claude Sonnet 5.5, 5 and 4.6, and Claude Haiku 5.5. Claude Opus 5.6 is not named among them, so review these jobs separately.

4. **Recompute cache costs.** A prompt cache read is billed at 10% of base input price on Claude Opus 4.8 and at 5% on Claude Opus 5.6. A formula with one fixed percentage will be wrong for one of the two.

5. **Read the Claude Opus 5.6 migration guide**, which describes what changes when coming from Claude Opus 4.8.